Claude Cowork's example task in the Claude product matrix, the comparison table in Anthropic's Claude Cowork product guide, is worded this way: "Read the five vendor PDFs in my Downloads folder, compare them on price and SLAs, and put the result in a spreadsheet." The request has three steps: reading local files, comparing the vendors on price and on SLAs (service-level agreements), and producing a spreadsheet.